A university IT administrator has a list of 240 staff user IDs and wants Claude spending for the whole group in one call.

The list is too long for a single filter on the Claude API's beta Get Cost By Dimension endpoint, `GET /v1/organizations/analytics/cost`. Each of these array filters accepts at most 100 items: `actor_ids[]`, `actor_types[]`, `agent_ids[]`, `api_key_ids[]`, `claude_project_ids[]`, `claude_tag_categories[]`, `claude_tag_user_ids[]`, `context_windows[]`, `deployment_ids[]` and `environment_ids[]`.

He has two ways forward. One is to split the 240 `user_...` IDs into three requests, with 100, 100 and 40 entries in `actor_ids[]`, and add up the results. The other is to leave the filter off, send `group_by[]=actor`, page through all the per-identity rows and keep the ones on his list.